# Tracing three secrets through a Claude Managed Agents session

Consider an agent on Claude Managed Agents that reads a mounted repository, calls a shipping-rates API from a script, and files issues through a Linear MCP server. It needs three secrets, and each one takes a different form. All are collected at session setup, once the agent config is settled.

**The Linear token** belongs to an MCP server, so it goes in a vault, the store for these credentials. Reuse a vault you have or make one with `vaults.create()`, then add the credential with `vaults.credentials.create()`. Every MCP server that the agent declares needs such a credential. The platform works out which credential serves which server by matching the URL, and it refreshes MCP credentials automatically.

**The shipping-rates API key** is supplied as an `environment_variable` credential. Inside the sandbox, the script sees a placeholder. The real key is substituted at egress, when the request leaves the sandbox.

**The repository token** is the `authorization_token` on the `github_repository` mount. A job with two repo mounts needs a token for each.

Credentials are write-only, so they can be stored but not read back out.

A last pass catches omissions before anything runs. List every MCP server and every repo mount, and confirm that each has its credential; one gap leaves the config under-resourced. Do the same for the job's actions, each of which must map to an enabled tool or an MCP server. If this agent were also asked to look up a carrier's holiday schedule online, `web_search` or `web_fetch` would have to be set to `enabled: true`.